When a larger team wants a single standard for its designs, an admin can approve one design system and lock down edits to it. The system in question is generated by Claude from reusable brand material such as logos, slide decks, screenshots and typography specs, and Claude checks its output against it. This admin option belongs to Claude Design from Anthropic, as described in July 2026 by Nate Parrott, a product designer at the company.